Why might a newer MCP (Model Context Protocol) proposal be discussed before one that has waited longer? Readiness date is only the last of three sorting rules. A ready formal review outranks a pre-review, and within the same category a roadmap-aligned proposal outranks one that is not; only then does the oldest readiness date win. Release managers apply this order under SEP-3398 (accepted 2026-10-14) and note the reason in the queue whenever they depart from it. Being queued promises no review slot and no place in a release.